**I took a repository out of a Claude Tag Bundle. The Activity Feed gives me a GitHub ID for it but no name. Bug?**

That's expected in two situations. In the `github_access_changes` items of `ccr_agent_proxy_profile_updated`, removed repositories show up by ID alone when the change was made with the Claude Tag API and your organization stores data outside the US. The same happens when your organization uses a customer-managed encryption key, might use one, or couldn't be checked for one.

Use the ID fields, such as `repo_ids_removed` for repositories that lost write access. IDs are the safer thing to depend on anyway, because names can be out of date. The Claude Tag API is in beta and open only to Claude Enterprise organizations.